One museum customer buys through Amazon Bedrock, another through Microsoft Foundry, and the company behind their visitor-guide chatbot wonders whether mid-conversation updates must be handled differently on each cloud.

The relevant feature is preserved thinking, under which changing `system`, `tools`, or an earlier message can invalidate later thinking and lead to a 400 error from the prefix check. Changing tools or instructions by appending the update is stable on all of these platforms:

- Claude API
- Amazon Bedrock
- Amazon Bedrock (bedrock-runtime)
- Claude Platform on AWS
- Claude Models on Google Cloud (Anthropic managed)
- Claude Models on Google Cloud (Google managed)
- Microsoft Foundry

On a supported model such as Claude Sonnet 5.5 (`claude-sonnet-5-5`), the chatbot follows one rule in every deployment. When a gallery closes, it leaves the earlier requests' content intact, adds the news at the end, and keeps it there afterward.